The gotchas file for the contract-review skill in Anthropic's Small Business plugin says that a contract with no limitation-of-liability clause leaves exposure uncapped under default law. It describes standard practice as capping liability at fees paid in the prior 12 months. The wording that it suggests adding is: "Each party's total liability shall not exceed the fees paid or payable in the 12 months preceding the claim." The plugin does not provide legal advice, and its outputs should be reviewed before use.